A codebase can lack any coherent mental model even when no single piece is bad, because the pieces were never designed to fit together. This happens, often unnoticed until late, when an AI has no written specs or architectural constraints to read, so that it works out foundational decisions afresh in every session and they drift. Anthropic's Founder's Playbook calls this agentic technical debt and says that it compounds. The guide contrasts it with ordinary debt, which accumulates gradually, can be paid down over time or in a dedicated sprint, and is partly acceptable in a minimum viable product (MVP) if managed before scaling.